**I'd like to tag each person joining our embedded Zoom meeting with an ID from our own system. I heard there's a field for that, capped at 36 characters. True?**

Yes. In the Zoom Meeting SDK Web Client View, `ZoomMtg.join()` accepts an optional string called `customerKey`, a custom ID with a maximum length of 36 characters. It is one of two parameters listed as optional for the join call. The other is `recordingToken`, also a string, which gives local recording permission. A join that passes a custom ID along with the four required parameters looks like this:

```javascript
ZoomMtg.join({
  signature, meetingNumber, userName, passWord,
  customerKey: 'attendee-42'
});
```